**When Claude Desktop updates stay blocked launch after launch**

On Claude Desktop 7.37095.0 or later, an update block ordered by the organization's bootstrap server, the endpoint that supplies each user's settings, never expires by itself. Server errors don't clear it: a `5xx` or `401` has no effect, and neither does a response to a request made with nobody signed in. Two things do clear it. The user can sign out, or the app can receive a usable response at launch that drops the setting or makes it `false`, after which blocking stops at that launch or the following one. The setting responsible is `disableAutoUpdates`, saved on the device when the server sent `true`.